Eight read-only tools handle market-level and miscellaneous lookups when Claude researches Polymarket and Kalshi through the Polywhaler plugin. Five have names beginning with "list": `list_markets`, `list_crypto_markets`, `list_outcomes`, `list_insider_events` and `list_oracle_editions`. Three begin with "get": `get_black_swan_status`, `get_active_methodology` and `get_usage`. One name contains the word "insider", but Polywhaler's listing states that a high trade score, its 0 to 100 rating of a Polymarket buy, is not evidence of insider trading.